**If I want a Zoom meeting that starts right away, I still have to send a start time and a duration, don't I?**

The Zoom plugin's example sends neither. In the rest-api skill of this Claude plugin, from the anthropics/knowledge-work-plugins repository, an instant meeting (one with no fixed time) is created with `"type": 1`, a `topic` and a `settings` object, with no `start_time` or `duration`. The settings shown are `join_before_host`, `waiting_room` and `approval_type`:

```bash
curl -X POST "https://api.zoom.us/v2/users/me/meetings" \
  -H "Authorization: Bearer ACCESS_TOKEN" \
  -H "Content-Type: application/json" \
  -d '{
    "topic": "Quick Team Sync",
    "type": 1,
    "settings": {
      "join_before_host": false,
      "waiting_room": true,
      "approval_type": 2
    }
  }'
```